**Q:** Hi all! I need to tweak how OkHttp behaves under the Anthropic Java SDK beyond the usual knobs. What are the steps to run Claude requests through my own tweaked version?

**A:** Start by confirming that the SDK's available network options can't do the job, because those are worth trying before you replace the default client. If they fall short, there are three steps:

1. In your build file, swap the `anthropic-java` dependency for `anthropic-java-core`.
2. Take the `OkHttpClient` class that ships in `anthropic-java-client-okhttp`, copy it into your own codebase, and make your changes there.
3. Build your client by constructing `AnthropicClientImpl`, or `AnthropicClientAsyncImpl` for asynchronous use, with that customized class.